A finance director at a property management firm has been asked whether AI help with resident messages pays off. He wants figures from a company that has already put it in front of customers.

Anthropic's case study of AppFolio, a real estate software company that uses Claude in Amazon Bedrock, lists four results. AppFolio tripled adoption rates, which the study attributes to Claude 3 Haiku's faster response times. It helped property managers save an average of 11 hours weekly on communications. It processed over half a million AI-suggested responses. And it reduced message response time by an average of 26 seconds.

When he cites the numbers, he should note two details from the same study: the 11-hour figure was reported by beta customers, and AppFolio's Teddy Ho worded the adoption gain as "almost tripled."